`SESSION_ID` and `ENVIRONMENT_ID` are placeholders in the `policy.yaml` of the anthropics/claude-quickstarts OpenShell demo for Claude Managed Agents. The script `on-work.sh` replaces them with the real IDs before it creates the sandbox. This matters because NVIDIA OpenShell matches a request's method and path, not its credentials. A wildcard in their place would let sandbox code move data to any other session it had a credential for, including one in someone else's organization. The work ID in the last two of the six allowed routes does remain a wildcard, so the heartbeat and stop of other work items in the environment carry the same risk.